A lookup script at a games studio prints "record deleted or never existed" each time a request for a flagged-message record comes back as 404. A teammate is sure that one of those IDs is real, and the script's author wonders whether the message is telling the truth.

It may not be. The script calls the Claude API's beta Get Review Case endpoint, `GET /v1/compliance/review/cases/{case_id}`, which reads one compliance review case: a record of messages that Anthropic flagged and sent to the organization to review. This endpoint returns an identical 404 in three situations: the case doesn't exist, the API key can't reach the case, or Anthropic hasn't sent the case. The response doesn't reveal which one applies.

The author should reword the output to something like "case not available to this key", and confirm that the script uses an Admin API key with the `read:compliance_review_cases` scope.